**What the `Pane` context shares with the band above the prompt**

Besides its own `pane:*` actions, Claude Code's `Pane` keybinding context, active when a mod's pane has focus, binds Tab, Shift+Tab, Enter and Escape to the same above-prompt actions as the band. The band is the shared strip above the prompt where mods draw buttons, input fields and selects. Those keys run `abovePrompt:next`, `abovePrompt:previous`, `abovePrompt:press` and `abovePrompt:leave`. Controls inside a pane also reuse the band's contexts: an input field uses `AbovePromptInput`, and a select uses `AbovePromptSelect`.